**Q: If Reg Monitor marks a rule change as "informational", we can skip it and only read the "material" ones, correct?**

No. The README for Reg Monitor, the regulatory-feed Managed Agent template in Anthropic's claude-for-legal repository, warns that digest items are "screened leads, not legal conclusions." The materiality filter that assigns those labels applies a configurable threshold, and it does not exercise legal judgment. Errors can run in both directions: a change classed as "informational" may still be material to the business, and a change flagged as "material" may turn out not to apply. The README says to review every digest. A licensed attorney decides whether an item requires action, disclosure, a policy change or escalation.